Ravi ships his reporting server as both an npm package and a nuget package. The npm build has reached `1.3.0` while the nuget build is still `1.0.0`, and he cannot tell which number the listing should carry. In the MCP Registry, the preview-stage registry for Model Context Protocol (MCP) servers, the top-level `version` in `server.json` stands for the overall release when several packages are listed. Each entry in `packages` keeps its own number.

```json
{
  "version": "1.3.0",
  "packages": [
    {
      "registryType": "npm",
      "identifier": "@my-username/my-server",
      "version": "1.3.0",
      "transport": { "type": "stdio" }
    },
    {
      "registryType": "nuget",
      "identifier": "MyUsername.MyServer",
      "version": "1.0.0",
      "transport": { "type": "stdio" }
    }
  ]
}
```

Ravi's server release is `1.3.0`, and the nuget entry stays at `1.0.0`.